**When exactly is it safe to `break` while reading events from a Claude Managed Agents session in Java?**

Two situations qualify. One is a terminated session, where `event.isSessionStatusTerminated()` is true. The other is an idle event whose stop reason is something other than `requires_action`. Keep reading through everything else. That includes a `requires_action` idle, which means the session is waiting on your client, and a session error, since work can stay open after one.

```java
try (var stream = client.beta().sessions().events().streamStreaming(session.id())) {
    for (var event : stream) { // direct iteration needs Java SDK 3.3.0+
        if (event.isSessionStatusIdle()) {
            if (!event.asSessionStatusIdle().stopReason().isRequiresAction()) break;
        } else if (event.isSessionError()) {
            System.out.println("\n[Error]");
        } else if (event.isSessionStatusTerminated()) {
            break;
        }
    }
}
```

This shows only the exit logic. A complete loop also prints messages and answers paused tool calls.